To see individual answers together with who gave them and when, an admin can download a file in which every response occupies its own row. Each row records the respondent's email and group, the time of submission, and the surface used, and every question gets its own column, with semicolons dividing multi-select choices. This is the CSV export of a Claude survey, reached through Analytics > Surveys on Enterprise plans, where surveys are in beta.